**Before I put Claude Haiku 5.5 in our product, I'd like to read how it was tested for safety. Does Anthropic publish anything on that?**

Yes, in the system card. The Claude Haiku 5.5 system card documents the model's safety evaluations and the decisions made about its deployment. You can read it here:

https://www.anthropic.com/document/claude-haiku-5-5-system-card

The name is easy to confuse with the system prompt, which is a separate publication: that one shows the prompt Claude Haiku 5.5 uses on claude.ai and the Claude apps. For safety evaluations and deployment decisions about `claude-haiku-5-5`, released October 7, 2026, the system card is the document to open.